**Finding out whether a Claude Desktop policy reaches a WSL session**

An administrator who sets a policy in Claude Desktop may want to know whether it takes effect when a user works in a Code session inside WSL (Windows Subsystem for Linux). From version 18.19841.0 on, Claude Desktop finds out by asking Claude Code directly whether it applies the policy values there. This is the policy status check for WSL, and a device needs version 18.19841.0 or a newer one to have it.